The wait tool and the `status` field on a `tool_result` are the async tool features of the Claude Messages API, and a request in the Message Batches API can use neither. The Message Batches API processes requests asynchronously, but that does not extend to async tools. The exclusion is narrow. Tools in general work in a batch, as do vision, caching and most other Messages API features, so a batched request can still carry tool definitions as long as it avoids those two items.